An on-call engineer has a kitchen timer on his desk. Each time it rings, he retypes the same request into Claude Code to check on a deployment. A friend told him to try `/schedule`, but it isn't available in his session, which authenticates through Google Cloud (Anthropic managed).

The `/schedule` command creates cloud scheduled tasks, which require a Claude subscription. They need a claude.ai sign-in and can't be reached from a third-party provider or with an Anthropic Console API key. His friend has such an account and he doesn't.

For scheduling on a cloud provider, Claude Code's alternative is the `/loop` command:

```
/loop
```

The same swap applies on all five cloud providers: Amazon Bedrock, Claude Platform on AWS, Google Cloud (Anthropic managed), Google Cloud (Google managed), and Microsoft Foundry. On each of them, `/loop` takes the place of `/schedule`.